**We've always run Sonnet with thinking switched off. On Claude Sonnet 5.6 the same Messages API request gets a 400. Would a lower effort level or `"between_tools"` get around it?**

Neither helps. Claude Sonnet 5.6 rejects the thinking types `"disabled"` and `"between_tools"` with a 400 error, whichever effort level you choose. Adaptive thinking is always on for this model.

The migration path is to remove the `thinking` field from the request (it is `Thinking` in the C# and Go SDKs) and begin at `low` effort. Effort is the parameter that controls how many tokens the model spends. In Python:

```python
import anthropic

client = anthropic.Anthropic()

response = client.messages.create(
    model="claude-sonnet-5-6",
    max_tokens=4096,
    messages=[{"role": "user", "content": "Summarize the benefits of code review."}],
    output_config={"effort": "low"},
)
```